**How do I check that Sentry is really connected?**

*Clicked Connect on the Sentry connector in Claude Tag. How can I tell it worked?*

Ask Claude. Go to a channel where the Sentry connector is on, start a new thread, and send:

```text
@Claude what can you access from this channel?
```

Once the connector is live, Sentry shows up in the list Claude gives back. Both conditions matter for the test: the channel has to be one where the connector is on, and the thread should be new, because new threads pick up a connector on their own while existing threads need you to ask Claude to use the service by name.